# Questions and answers: the security policy of claude-tag-plugins

**What is this policy, and whose is it?**
It is the SECURITY.md file in anthropics/claude-tag-plugins, a GitHub repository maintained by Anthropic. The repository contains plugins that link the @claude agent to SaaS services, packaged one service per plugin so that a workspace can connect exactly the services it uses. The file opens by thanking readers for helping to keep claude-tag-plugins, and the systems the plugins interact with, secure.

**Where are Anthropic's bug bounty rules written down?**
According to the policy, Anthropic's HackerOne program page, at hackerone.com/anthropic, is the place where the Bug Bounty Program Guidelines are defined. SECURITY.md links to that page under the heading "Anthropic Bug Bounty."

**What priority does Anthropic say it gives to security?**
The policy calls the security of Anthropic's systems and user data the company's top priority.

**How does Anthropic describe its view of outside researchers?**
SECURITY.md says: "We appreciate the work of security researchers acting in good faith in identifying and reporting potential vulnerabilities."

**A researcher has validated a vulnerability in, for example, the grafana or hubspot plugin. Where should the report go?**
It should go to HackerOne, where Anthropic's security program is managed. The policy asks that any validated vulnerability in the repository's functionality be reported through the HackerOne submission form, found at https://hackerone.com/4f1f16ba-10d3-4d09-9ecc-c721aad90f24/embedded_submissions/new.

**Are the form and the program page the same link?**
No. The claude-tag-plugins policy gives two HackerOne addresses: the submission form takes vulnerability reports, and the program page defines the bounty guidelines.